**Manual permission mode**

Manual is a permission mode in the Claude desktop app's Code tab in which Claude Code proposes each change and holds off on applying it until you approve. While in this mode you see three things:

1. A diff showing exactly what will change
2. Buttons to approve or decline each change
3. Real-time updates as Claude works through your request

The current permission mode appears in the row under the prompt box.